# A database administrator's questions about the Claude apps gateway

**Can the gateway use our Postgres-compatible distributed SQL cluster?**
No. The Claude apps gateway supports PostgreSQL itself, whether you host it or buy it as a managed service, at the gateway's minimum version or later. Speaking the Postgres protocol isn't enough, and databases that only implement the protocol are unsupported.

**Does the gateway expire old rows itself?**
It runs two cleanup jobs. One loops every 30 seconds and expires rows in the `kv` table whose time to live (TTL) has passed. The other is an hourly sweep that enforces the retention windows on the spend tables.

**What is in `kv`?**
It has two kinds of rows: device grants from the sign-in device flow, with a 10-minute TTL, and rate-limit counters. Retention there is a TTL per row.

**Which tables hold personal data?**
Two contain personally identifiable information (PII). In `principal_emails`, the gateway stores the last-seen email, display name, and identity provider (IdP) groups of each principal, the identity it tracks. In `principal_groups`, present from gateway v2.1.317, it stores the IdP groups that appeared in each principal's tokens, organized by UTC day.

**How long do those rows stay?**
`admin.identity_retention_days` controls both tables and defaults to 90. The starting point differs. A `principal_emails` row ages from the principal's last activity, while a `principal_groups` row ages from its own day.

**Does this database need backups?**
If the deployment uses spend limits, back it up regularly. Spend tracking and the configured caps are lost if the database is lost.